**`onMeetingStatusChanged` as a full implementation**

`onMeetingStatusChanged(MeetingStatus status, int iResult)` is the callback that the Zoom plugin's Windows Meeting SDK guide (`anthropics/knowledge-work-plugins`) uses to show a full implementation. Its body is a `switch` on `status` with five named cases and a `default` case that logs the status as unknown.

```cpp
void MeetingServiceEventListener::onMeetingStatusChanged(MeetingStatus status, int iResult) {
    switch (status) {
        case MEETING_STATUS_IDLE:
            std::cout << "[MEETING] Status: IDLE" << std::endl;
            break;
        case MEETING_STATUS_CONNECTING:
            std::cout << "[MEETING] Status: CONNECTING" << std::endl;
            break;
        case MEETING_STATUS_INMEETING:
            std::cout << "[MEETING] Status: IN MEETING" << std::endl;
            if (onInMeetingCallback) {
                onInMeetingCallback();  // Trigger custom logic
            }
            break;
        case MEETING_STATUS_ENDED:
            std::cout << "[MEETING] Status: ENDED (Reason: " << iResult << ")" << std::endl;
            if (onMeetingEnded) {
                onMeetingEnded();  // Trigger custom logic
            }
            break;
        case MEETING_STATUS_FAILED:
            std::cout << "[MEETING] Status: FAILED (Error: " << iResult << ")" << std::endl;
            break;
        default:
            std::cout << "[MEETING] Status: UNKNOWN (" << status << ")" << std::endl;
            break;
    }
}
```